A prompt that holds both instructions and examples has to show Claude which text is which. XML tags draw that boundary for current Claude models, such as Claude Haiku 4.5 and the Claude 4.6 and later models. The instructions stay outside, every sample gets its own wrapper, and an outer tag collects several samples:

```xml
Write a one-line greeting in the tone of the examples.

<examples>
  <example>Welcome back, good to see you.</example>
  <example>Hello again, let's get started.</example>
  <example>Glad you're here today.</example>
</examples>
```

The wrapper for one sample is `<example>`, and the tag around the group is `<examples>`.